**`SystemMessage` for verifying plugins (Python Agent SDK)**

`SystemMessage` is imported from `claude_agent_sdk` and lets Python code recognize system messages in a Claude Agent SDK session. The one whose `subtype` is `"init"` is the initialization message, which shows the Claude Code plugins that loaded successfully. Its `data` holds the keys `"plugins"`, `"skills"` and `"slash_commands"`. This check runs inside the `async for` loop over `query()`:

```python
from claude_agent_sdk import query, ClaudeAgentOptions, SystemMessage

if isinstance(message, SystemMessage) and message.subtype == "init":
    print("Plugins:", message.data.get("plugins"))
    print("Skills:", message.data.get("skills"))
    print("Commands:", message.data.get("slash_commands"))
```